Forty lunches arrived for a meeting of fourteen. The catering company's order-intake tool, which turns customer emails into kitchen tickets through the Claude API, had recently been moved to a cheaper model, and the developer's dashboard showed only a lower price per request.

A failed task on a cheaper model is paid for three times. The tokens of the failed attempt are still billed. The retry is billed too. Then comes whatever the failure costs downstream, in this case wasted food and a second delivery.

This is why cost and quality are read together in every decision about Claude API spend, and why the unit is cost per completed task, not cost per token. The developer should count only correct tickets as completed, charge failed attempts and retries against them, add the cost of mistakes that reached the kitchen, and compare models on that total.